The Configuration Interaction Audit in the Claude Security plugin for Claude Code has Claude record the target's configuration resolution order while inventorying its runtime options. That record covers precedence across sources, last-write-wins rules, includes, conditional configuration blocks and reload semantics. Any path along which a security-relevant setting is silently overridden by a later or higher-precedence source is counted as an interaction site. The audit is stage 3 of the plugin's attack-surface-analysis skill.